Whether to accept lower-confidence legal sources is a lawyer's decision, and Anthropic's privilege-log-review skill is written to keep it that way. Suppose a query to Westlaw, CourtListener, Trellis, Descrybe or a firm platform comes back with few or no results on the forum's privilege-log rule, its waiver doctrine or a local variant. The instruction to Claude is to say what turned up and halt, rather than patch the hole with web search or model knowledge unasked. This skill, found in the litigation-legal plugin of the claude-for-legal repository, calls the instruction its "no silent supplement" rule.